**Handlers for `user_profile.program_status_updated`: two assumptions that fail**

A `user_profile.program_status_updated` event on Claude Platform says that a customer's Enterprise Frontier Safeguards (EFS) status might have changed, and events don't map one to one onto changes. The first unsafe assumption is that each change yields exactly one event. Several can arrive for a single change, each with its own top-level `id`. The second is that every event reflects a difference. A retrieved user profile may show `programs.efs`, the field holding EFS status, looking just as it did before.